A security architect at an energy company, Luis, is weighing two approaches. Fixed automation behaves predictably but cannot adjust to surprises, while reasoning agents adapt but leave him wanting more control. He would prefer not to choose one over the other.

Charlotte Agentic SOAR, the orchestration part of CrowdStrike Charlotte AI, combines the two in order to orchestrate an agentic security workforce. Its Claude Marketplace listing describes it as joining "the precision of security automation with the adaptability of agentic reasoning." According to the listing, each half has its own role: structured logic ensures consistency and control, while "mission-ready agents think, decide and act in real time" to provide agility when it matters most. The first answers Luis's need for control, and the second his need for adaptation.